# Exam-style questions with model answers: data handling in Claude Managed Agents

These questions concern Claude Managed Agents, where a session runs an agent in a sandbox. The sandbox is either a cloud sandbox (a `type: cloud` environment, in beta on every model) or a self-hosted sandbox on your own infrastructure.

**1. An agent finished its task a week ago and nobody has touched the session since. What has happened to the transcript?**

It still exists. Sessions are stateful resources, and a transcript persists until it is deleted. Removing it requires deleting it.

**2. State the zero data retention (ZDR) status of Managed Agents in full.**

The product is not eligible for ZDR, except for self-hosted Managed Agents under Legacy ZDR. A full answer adds the note that accompanies the status: sessions hold state, and their transcripts remain until you delete them.

**3. A student writes, "Cloud sandboxes qualify for ZDR under Legacy ZDR." Mark the statement.**

Incorrect. The sole eligible case is self-hosted Managed Agents under Legacy ZDR. An environment with `type: cloud` is outside that case and is not ZDR eligible.

**4. Another student writes, "Any self-hosted deployment is ZDR eligible." Mark the statement.**

Incorrect as written, because it omits a condition. The exception names self-hosting and Legacy ZDR together.

**5. Can a project that needs HIPAA eligibility obtain it by choosing a particular Managed Agents sub-feature?**

It cannot. The HIPAA status is "Not eligible", and it applies to all Managed Agents sub-features, cloud sandboxes included. The self-hosted Legacy ZDR exception belongs to the ZDR status and does not appear in the HIPAA status.